# Code review: a report step for a Claude app's eval

A pull request adds this step to build the report for an eval made with the claude-api skill. `<base directory>` stands for the directory where the skill was extracted, and `.claude/hillclimb/<flow>/` is the flow directory that holds the results.

```bash
cd "<base directory>/shared/evals/report"
node build-report.mjs .claude/hillclimb/<flow>/
```

**The `cd` breaks the argument.** The flow path is relative to the project, so it no longer resolves from inside the skill directory. Stay in the project and spell out the base directory.

**The full builder is assumed to exist.** `build-report.mjs` is the full viewer, offering all metric scores and side-channel columns in a sortable table, click-through transcripts with tool calls and attachments rendered, per-round diffs and trend charts. The skill does not extract it or its `lib/`, so the file is usually missing.

**The author's proposed fallbacks are rejected.** One idea was to copy a `build-report.mjs` into the repository. Builders run unattended each round on the user's standing approval, so only the copy in the skill directory may execute: writes there, outside the project, still pass through a permission prompt. The other idea was a hand-written HTML index. The skill already has `build-report-lite.mjs`, which reads the same flow directory and writes the same `trajectory/scores.tsv` as the full builder.

**Requested change:**

```bash
R="<base directory>/shared/evals/report"
B="$R/build-report.mjs"; [ -f "$B" ] || B="$R/build-report-lite.mjs"
node "$B" .claude/hillclimb/<flow>/
```

This version prefers the full builder and falls back to the lite one. On a machine with `bun` and no `node`, swap the command name.